Dropping a single workspace from a telemetry destination's workspace list in the Claude API is done with a `DELETE` request. The URL carries the destination's ID in `{destination_id}` and ends with the ID of the workspace to drop in `{workspace_id}`:

```
DELETE /v1/organizations/telemetry_destinations/{destination_id}/workspaces/{workspace_id}
```

A request removes one workspace from that destination's list. Among the organization endpoints, this operation is named Remove a Telemetry Destination Workspace.